An observability consultant, Henrik, is building a status page for a client that uses the Claude API. He wants to show how trace deliveries have been going and has to decide how far to trust the freshness of the numbers.

The Claude API's beta Telemetry Destinations describe delivery results with two objects. `BetaTelemetryDestinationDeliveryHealth` holds the most recent delivery results that the API records for a telemetry destination, which is an OpenTelemetry destination registered for an organization. `BetaTelemetryDestinationSignalDeliveryHealth` holds the most recent results for one signal of a destination. Retrieving a destination reads its most recent delivery results:

```
GET /v1/organizations/telemetry_destinations/{destination_id}
```

In both objects the values can lag behind the latest deliveries, so Henrik labels them as recent results and avoids calling them live.